Matter slugs in the `matter-workspace` skill of Anthropic's claude-for-legal product-legal plugin are the short names that identify matters, written in lowercase with hyphens, such as `acme-msa-2026` or `vendor-xyz-nda`. The `new` subcommand first confirms that the slug is not already present in `matters/<slug>/` or `matters/_archived/<slug>/`, and asks the user to pick a different one if it is reused. Should a slug exist in both the archived and active sets, the archived matter is preserved under `_archived/<slug>/`.